A QA tester, Amara, types a made-up order number into a teammate's support chatbot, and the Python script stops with an exception from the lookup function. She wants to suggest a fix.

The Claude Cookbook's customer service agent recipe (April 3, 2024) handles this case in its simulated client-side tools, the local functions that run when Claude requests a call through the Claude API. Given an unknown ID, each one returns a value instead of raising an error:

- `get_customer_info` returns `"Customer not found"`.
- `get_order_details` returns `"Order not found"`.
- `cancel_order` returns `False`, and `True` for a known order.

The lookups use a dictionary default, as in `orders.get(order_id, "Order not found")`. Cancellation checks a list:

```python
def cancel_order(order_id):
    # Simulated order cancellation
    if order_id in ["O1", "O2"]:
        return True
    else:
        return False
```

The returned value goes back to Claude like any other tool result.